**The Pinecone query response: `matches`, `namespace`, `usage`**

`matches`, `namespace` and `usage` are the three top-level fields of the `index.query` response shown in the Claude Cookbook's Pinecone retrieval-augmented generation recipe (Python, February 18, 2024). `matches` is a list whose entries each have an `id`, a `metadata` dictionary, a `score` and an empty `values` list. In the example `top_k=5` query, `namespace` is an empty string and `usage` reports `read_units` of 6. The excerpt below shows one of the five matches, with its description shortened.

```
{'matches': [{'id': 'description_1771',
              'metadata': {'description': 'Product Name: Scientific Explorer ...'},
              'score': 0.772703767,
              'values': []}],
 'namespace': '',
 'usage': {'read_units': 6}}
```